Seeing `StructuredOutput` in a run summary of the Claude Cookbook's scheduled repository reviewer does not mean an extra tool was granted. The entry only delivers the reply, and it appears because the Python Claude Agent SDK options request a schema-shaped answer through `output_format`. Remembering the last review is handled separately: a scheduled follow-up hands the earlier session id to `resume`, while the first, cold run passes `None` there.

```python
from claude_agent_sdk import ClaudeAgentOptions

def options_for(schema, resume_session_id=None):
    return ClaudeAgentOptions(
        output_format={"type": "json_schema", "schema": schema},
        resume=resume_session_id,
    )
```